Over a year, a beekeeping-supply shop has grown its own gatekeeper: a script that inspects every action the ordering assistant proposes and texts the owner about risky ones. The developer wants to know which Claude Platform API could take over that screening.

The answer is the Managed Agents API, which supports permission policies. These policies control which calls can run across the agent toolset, MCP toolsets and custom tools. On that API they are always on, and they are in beta, with the beta header `managed-agents-2026-04-01` required. There is no activation step, so the developer's work is choosing a policy in the agent's `tools` configuration: `auto` has the server allow, deny or ask, `always_ask` holds each call for approval, and `always_allow` runs calls without a check. The shop's application runs custom tools itself, so it must still check each call's outcome first.